**Archiving a Claude Desktop project just tidies it away, doesn't it? I have a task still running in one.**

Wait for the task to finish if your third-party (3P) deployment has the `projectCoordinatorEnabled` setting on. Claude Desktop v20.12914.0 (2026-12-31) changed archiving in that case so that it stops running work.

After archiving, you can still read the project's chats and tasks, and that holds for projects archived before the update too. You can't continue them while the project is archived, though. To go on with a chat or task, unarchive the project first. These rules apply where `projectCoordinatorEnabled` is on, so ask your administrator if you don't know how it is set.